When an end customer closes their account or requests erasure of their data, a developer on Claude Platform can permanently remove the user profile created for that customer. The details that the developer provided go with it, among them the profile's `name`, its `external_user_details`, and its `metadata`. There is no undo. The request that does this is `DELETE /v1/user_profiles/{id}`, where `{id}` is the profile's `uprof_` ID.